Last time this developer patched five problems in one commit, he couldn't tell which patch had helped. Now his camping-gear advisor has several spots that alter earlier parts of its Claude Messages API requests. Under preserved thinking, any change to the prefix (the `system` prompt, `tools`, and messages before a `thinking` block) invalidates that block.

The Fix step of `/claude-api preserved-thinking-migration`, a subcommand of Claude Code's `claude-api` skill, avoids his old trouble. It replaces each edit with the matching pattern from "Change tools or instructions without failing the prefix check", and it measures again after each replacement. Measuring means replaying captured sessions with `"drop_block"` to see which conversations lose `thinking` blocks. These replays are real requests billed at the model's normal rates; the skill states the cost and asks for approval before sending them.